Reviewing a pull request for a pharmacy-locator chatbot, a senior PHP engineer notices that the message handler builds a brand-new Claude assistant, with identical settings, each time a customer opens the chat window. The author assumed that the assistant vanished when the conversation ended.

With Claude Managed Agents it does not vanish. An agent, the object holding the model, system prompt and tools, persists after creation. The application calls `$client->beta->agents->create` once, stores the returned ID, and passes that ID to every later session, which is the individual run. `agents->create` should not appear in the request path at all.

```php
// Chat handler: both IDs were saved during setup
$session = $client->beta->sessions->create(
    agent: $storedAgentId,
    environmentID: $storedEnvironmentId,
);
```

The fix in the pull request is to move the create call into setup. Anthropic's recommended alternative is to define the agent in a version-controlled file and sync it with the CLI command `ant apply`.